**Q: I searched Claude Code for an install step for the `claude-api` skill and found nothing. Did I miss something?**

No step is missing. The `claude-api` skill, which gives Claude up-to-date reference material for the Messages API and Claude Managed Agents (beta), ships bundled with Claude Code and needs no installation there.

Installation matters when you work somewhere else. The skill is also published in the open-source Anthropic skills repository at github.com/anthropics/skills, and from there it can go into any environment that supports Agent Skills. One way is `npx`:

```bash
npx skills add https://github.com/anthropics/skills --skill claude-api
```